Finding an MCP server and then using it, by way of common discovery mechanisms, is a problem that the Model Context Protocol project has assigned to a dedicated group. That group is also expected to explain where its mechanisms sit among broader efforts to standardize discovery across AI. The body holding this mission is the Server Card Working Group, whose group type in its charter is Working Group.